**Keeping page images within 1024 by 1024 before sending them to Haiku**

Page images bound for Claude Haiku 5.5 in the Claude Cookbook's sub-agent recipe are limited by default to a maximum size of `(1024, 1024)`. Any rendered page that is larger gets reduced with `image.thumbnail(max_size, Image.Resampling.LANCZOS)`, while smaller ones are left as they are. Each image is written in PNG format to an `io.BytesIO()` buffer and converted to text with `base64.b64encode(image_data.getvalue()).decode("utf-8")`. The caller receives a list of these strings, one for every page, from this Python function:

```python
def pdf_to_base64_pngs(pdf_path, quality=75, max_size=(1024, 1024)):
```